Not even a Primary Owner can turn on tunnels to private Model Context Protocol (MCP) servers from inside claude.ai. That step belongs to Anthropic, which enables them separately for each organization. Two conditions come first: an Enterprise plan, and no compliance configuration that rules tunnels out. An eligible organization then asks its Anthropic account team for Claude Enterprise MCP tunnels, quoting the ID from **Organization settings > Organization and access**.